Before a morning meeting, a salesperson at a brokerage asks the analyst one thing: does the cash flow model say the stock is cheap compared with where it trades? The initiating-coverage skill's Task 3 workflow, published in Anthropic's financial-services repository, gets there in two moves. It divides equity value from the discounted cash flow (DCF) analysis by diluted shares outstanding to get a price per share. It then compares that price with the current stock price, and the gap is the implied upside. The illustrative example:

```
Price Per Share = $4,619M / 100M = $46.19

Current Stock Price: $42.00
Implied Upside: 10.0%
```

The diluted share count is extracted from the Task 2 financial model. The repository states that its agents draft work for review by a qualified professional and do not make investment recommendations.